**I typed /recap myself in our Slack thread and Claude Code answered "/recap only runs when you ask for it yourself in this session". But I did ask for it myself!**

You wrote it, but it reached the session as a relayed message, and Claude Code has no way to tell that a relayed or automated message came from the person whose account runs the session. `/recap` runs only on your own input. A request relayed from a Slack, Teams, or project thread gets that notice in place of a summary, and so does one sent by a cloud scheduled task or another program. Open the session directly, for example in its terminal or at claude.ai/code, and run `/recap` there.